**Encryption key calls show up in our Google Cloud audit logs without any setup, yet other Claude calls don't. Is that a bug?**

That behavior is expected on Claude Models on Google Cloud (Anthropic managed). Cloud Audit Logs files every API route under one of two log types, and their defaults are opposite.

Admin Activity logs are always on. They cover the encryption key routes, along with some other organization-level routes that the IAM permissions page doesn't list. That explains why your encryption key calls appeared with no configuration.

Data Access logs cover most other routes and stay off until someone turns them on for `claude.googleapis.com`. To see which type a given route uses, check the IAM permissions reference for this offering, keeping in mind that it omits some of those organization-level routes.